**My task needs Claude to run one shell command, so a terminal has to be on the desktop. What precautions go with that?**

Two apply when you use the beta computer toolset in the Python or TypeScript SDK. First, ask a person before keyboard input and before clicks, using your `confirm` approval callable. Second, isolate the desktop so that a command reaches no further than the task requires.

The reason is keyboard focus. Once a terminal, run dialog, or launcher holds it, `type`, `key`, and `hold_key` execute whatever Claude types, and a click alone can start a program. For tasks that don't need such an application, keep terminals, run dialogs, and launchers off the desktop entirely.